**Q: What key types work for a server certificate I issue for a Claude Enterprise MCP tunnel? I usually protect private keys with a passphrase, too.**

Skip the passphrase here: the key of a server certificate that you issue for the MCP tunnel must have none. For the key type, you have two choices. RSA works at 2,048 bits or larger, and ECDSA works on the named curve P-256, P-384, or P-521.

An RSA key below 2,048 bits or an ECDSA key on another curve doesn't meet the requirement. You supply the certificate and key as the PEM-encoded files `tls.crt` and `tls.key`. These rules apply only when you issue the server certificate yourself.